Before copying agent history into her company's reporting database, Fatima has to design the table, and she needs to know which columns each record fills. The records come from `GET /v1/deployment_runs` in Claude Managed Agents (beta), where each item is a deployment run, the record of a deployment firing its agent.

A run object has eight fields:

- `type` is always `"deployment_run"`.
- `id` is the unique identifier, in the form `drun_...`.
- `agent` is a snapshot of the agent at fire time.
- `created_at` is the time the run record was persisted.
- `deployment_id` names the deployment that produced the run.
- `error` is populated on creation failure.
- `session_id` is populated on success.
- `trigger_context` describes what triggered the run.

Fatima makes `id` the primary key. She allows nulls in the `error` and `session_id` columns, since exactly one of the two is non-null in any run.